**Q: I'm reading the HTML that the session-report skill produced. What is the exact markup for one finding, and what belongs in each part?**

Anthropic's session-report skill for Claude Code gives one line of exact markup per finding. Its own example is:

```html
<div class="take bad"><div class="fig">41.2%</div><div class="txt"><b>cc-monitor</b> consumed 41% of the week across just 3 sessions</div></div>
```

The `.fig` element holds one short number, which can be a percentage, a count or a multiplier like `12×`. The `.txt` element holds one plain-English sentence that names the project, skill or prompt concerned, and the subject of that sentence is wrapped in `<b>`, as `cc-monitor` is above.